The CEO of a fund-owned services company hears that her business was marked as not yet ready for an AI project while a sister company was cleared. She asks her board member how that call was made.

The fund used the `ai-readiness` skill from the private-equity plugin in Anthropic's anthropics/financial-services repository, which puts three gate questions to every company. Is the data there, as a clean input such as a customer list, invoice feed or contract repository, without a 6-month data project first? Is there an owner, someone on the management team who will drive it, not a sponsor who will "support" it? Can it be piloted in 30 days, with one team, one workflow and off-the-shelf tooling? Three yes answers mean "Go". Any no means "Wait", with a note on what unblocks it, so she should ask for that note.